The communications officer at a small charity has filmed conversations with volunteers and wants to know the steps between raw files and an edited piece. With the Eddie AI plugin from the Claude marketplace, he does three things. First, he uploads the footage to Eddie. Second, he gives Claude the link to that Eddie project. Third, he asks for what he needs in ordinary language, such as a short story drawn from the interviews. The work is then divided between the two: Claude reads the transcripts and checks the shots, and Eddie builds the edit. The footage itself goes to Eddie, and what he hands to Claude is the project link together with his request.